**The `tool_result` block's position in `messages`**

A `tool_result` block, which reports the outcome of a Claude API text editor edit, belongs inside a `user` message. That message comes after the `assistant` message containing the `tool_use` block it answers, and its `tool_use_id` repeats that block's `id`. For a successful replacement, the content can be a plain string. This example answers a call whose `id` was `toolu_01PqRsTuVwXyZAbCdEfGh`:

```json
{
  "role": "user",
  "content": [
    {
      "type": "tool_result",
      "tool_use_id": "toolu_01PqRsTuVwXyZAbCdEfGh",
      "content": "Successfully replaced text at exactly one location."
    }
  ]
}
```